`ArgumentError` is the exception that the Anthropic Ruby SDK raises when `client.messages.create` is given `stream: true`. It signals that the wrong method was chosen for streaming a Claude API response. The repair is to remove the flag and call `client.messages.stream` instead.

```ruby
# Raises ArgumentError:
# client.messages.create(..., stream: true)

# Streams:
stream = client.messages.stream(
  model: :"claude-opus-5-6",
  max_tokens: 64000,
  messages: [{ role: "user", content: "Describe a lighthouse" }]
)
```